Jun is tidying an old build system with Claude Code and worries about accidents. A cleanup command might delete files in the wrong folder, or an install step might download a script from a website he has never heard of. Reading every command closely hasn't made him feel safe, and he sometimes uses auto mode, in which Claude Code can approve commands without asking him.

Bash sandboxing is suited to catching these inadvertent mistakes. It runs Claude's shell commands within operating system limits, so a stray command can fail instead of changing files outside the folder he started Claude Code in or connecting to a website he hasn't allowed. The limits hold for sandboxed commands whether Jun approves them himself or uses auto mode.

He enables it with `/sandbox`. In auto mode, Claude can still rerun a blocked command outside the sandbox without asking.